Mock JSON, which stands in for real data, is replaceable in Anthropic's Agent SDK workshop repository, anthropics/agent-sdk-workshop. A developer who has been working with mock data and now wants an actual API behind it can trade the JSON for a real API call without learning concepts beyond those the workshop already taught. The recipe for that change is `extend/connect-a-real-api.md`.